**Q: I'm new to this and the message bus idea feels abstract. Could you walk me through a concrete system that uses it?**

A: Anthropic's post "Multi-agent coordination patterns" (April 10, 2026) uses an example security operations system, where agents publish and subscribe to events. A triage agent classifies incoming alerts by severity and type. It routes high-severity network alerts to a network investigation agent and credential-related alerts to an identity analysis agent. Those investigators may publish enrichment requests, which a context-gathering agent fulfills. Findings then flow to a response coordination agent that determines the appropriate action.

The post gives three reasons for the fit: events flow from one stage to the next, teams can add new agent types as threat categories evolve, and agents can be developed and deployed independently.